Must open cases be closed before an upgrade? A car-repair shop's diagnostic assistant runs on Claude Sonnet 5, and mechanics return to the same conversation over several days. Moving to Claude Sonnet 5.6 means revising the system prompt and tightening tool schemas, and the developer worries about Sonnet 5.6's prefix check, which by default returns a 400 error if anything before a returned `thinking` block has changed.

When the starting model is Claude Sonnet 5, Sonnet 4.6, Sonnet 4.5, Sonnet 4 or Haiku 4.5, system prompt and tool changes can be made at the moment of switching. One exception applies: if a conversation already holds blocks from a model with preserved thinking, the failing blocks must also be dropped. That takes the `thinking-binding-controls-2026-08-01` beta header and this setting until the conversation ends:

```json
"thinking": {
  "type": "adaptive",
  "block_binding": { "prefix_mismatch_behavior": "drop_block" }
}
```

Dropping blocks can raise output tokens.